**Creating an action URL for a user profile in TypeScript**

An action URL is created for one particular user profile, so the request is a POST to the `action_urls` sub-path beneath that profile's URL. The object that comes back has the type `UserProfileActionURL`. To make this request with Anthropic's TypeScript SDK, pass the profile's ID as the first argument to `client.userProfiles.actionURLs.create`.

```ts
// POST /v1/user_profiles/{user_profile_id}/action_urls
client.userProfiles.actionURLs.create(userProfileID, { ...params })
```